Refreshing the page three times hasn't helped. An intern at a regional newspaper, assigned to build a headline suggester on the Claude API, is signed in to the Claude Console, but the button for making a credential is grayed out.

Permissions are the place to look. The credential is a Developer API key, the secret that lets code call Claude, and creating one requires a role that allows it. Separately, an organization admin can turn off key creation. Either condition can leave **Create key** missing or disabled on `platform.claude.com/keys/api-keys`.

The intern's next move is to learn which condition applies: whether her role permits creating keys, and whether an admin at the newspaper has switched creation off. "Who can create which key" on the Developer API keys page lists the roles that can create keys and explains what to do.